**Questions and answers: what self-hosted Claude Managed Agents can lose, and when**

*A tool call ran twice in the middle of a long turn. Why?*
On Kubernetes and Docker Compose, the sandbox that runs the agent stops after roughly 1 hour, and the turn moves to a new one. The call in progress starts over from the beginning. The exception is a call that your client approved, which comes back as an error.

*Can I raise the limit or listen for the switch?*
Neither is possible. The limit has no setting, and the client gets no event. The replacement sandbox is usually running within about 6 minutes on Kubernetes and about 2 on Docker Compose.

*What survives that switch?*
Files in `/workspace` do, along with whatever the interrupted call left there. Files in `/tmp` and unsaved memory store changes do not, and background commands aren't started again.

*Can unsaved memory store changes be lost in another way?*
Yes, by deleting the session. Archive it before deleting, so that the sandbox has time to save them.

*Is `/workspace` ever lost while a session can still continue?*
On Docker Compose it can be, once the session's volume has been removed. The session then gets its Git repositories cloned anew, with none of its other files.

*What should a long turn do about the 1-hour limit?*
The agent should upload or push work progressively and stay away from commands that are harmful when executed twice.